**"Remember for this channel" in Claude Tag**

The phrase "remember for this channel" tells Claude Tag to save something to its memory for that channel, meaning the notes Claude can use in later threads. Write it like this:

```
@Claude remember for this channel: …
```

It suits things that matter, such as corrections, preferences, and the reason behind a decision. Corrections saved this way help Claude's work in the channel improve over time. The phrase is also the fix for a correction that was stated once in a thread and never marked as applying to the channel going forward.